**What does one "turn" look like in practice when a task budget is set and Claude uses tools? I can't picture where it starts and stops.**

An agentic turn is everything Claude does in response to one user message that carries no tool results, and it can span several requests. Anthropic's example uses three requests sharing a 100,000-token budget:

1. The user asks for a security audit. Claude calls `bash` and stops with `stop_reason: "tool_use"`.
2. The client runs the tool and resends the history with a `tool_result`. Claude makes a second tool call.
3. The client appends that result. Claude writes its final report and stops with `stop_reason: "end_turn"`.

Messages containing `tool_result` blocks continue the same turn. Task budgets are in beta (header `task-budgets-2026-03-13`) on supported models such as `claude-opus-5-6`.